Spanner is a plugin in the Claude Marketplace, the catalog on claude.com where plugins can be added to Claude. It is filed under the Databases category. Its purpose, as its listing states it, is to let users "Connect and interact with Spanner data using natural language." A person with the plugin added to Claude can therefore work with data held in Spanner by writing in ordinary language.